A grant-writing app shows users three buttons: "Strongest", "Middle ground" and "Quick draft". Nobody has decided which Claude model sits behind each one, and the developer wants a defensible mapping.

Claude Platform model IDs can be chosen from the trait being asked for:

- "Most capable model" and "most powerful" both mean Claude Fable 5.2, `claude-fable-5-2`.
- "Balanced" means Claude Sonnet 5.6, `claude-sonnet-5-6`.
- "Fast" and "cheap" both mean Claude Haiku 5.5, `claude-haiku-5-5`.

So "Strongest" gets `claude-fable-5-2`, "Middle ground" gets `claude-sonnet-5-6`, and "Quick draft" gets `claude-haiku-5-5`. A request for the most powerful model leads to the Fable family rather than to an Opus model. Speed and low cost share one answer, so a fourth "Budget" button would send the same ID as "Quick draft".